An engineer at a logistics company, Farah, has one narrow job for a model: sorting carrier messages in her company's own style. Her team works on Amazon's cloud, and she wonders whether a Claude model can be trained further on their task instead of being steered only by prompts.

That process is called finetuning, which adapts a model to a custom task. The Claude Cookbook has a tutorial on it, "Finetuning Claude 3 Haiku on Bedrock", written by David Hershey and published in August 2024 under the Fine-Tuning category. It gave a step-by-step guide to finetuning Claude 3 Haiku on Amazon Bedrock for custom tasks.

Two conditions matter when Farah follows it. The model is Claude 3 Haiku, an older model, and the platform is Amazon Bedrock. The tutorial's steps were written for that pairing as of August 2024.